**`client.Beta.UserProfiles.ActionURLs.New` (Anthropic Go SDK)**

`client.Beta.UserProfiles.ActionURLs.New` creates an action URL for a user profile. It is a beta method of the Anthropic Go SDK and maps to POST /v1/user_profiles/{user_profile_id}/action_urls. The arguments are the context, the `userProfileID` string and an `anthropic.BetaUserProfileActionURLNewParams` value. The result is `*anthropic.BetaUserProfileActionURL`, paired with an `error`.

```go
client.Beta.UserProfiles.ActionURLs.New(ctx context.Context, userProfileID string, params anthropic.BetaUserProfileActionURLNewParams) (*anthropic.BetaUserProfileActionURL, error)
```